**Does the Python Agent SDK need Claude Code installed separately?**

No extra installation step is needed: the Claude Code command-line interface ships inside the Claude Agent SDK for Python package, and that bundled CLI is what the SDK runs unless told otherwise. Someone who wants a particular version, or a copy installed system-wide, has two routes available. One is installing Claude Code on its own:

```bash
curl -fsSL https://claude.ai/install.sh | bash
```

The other is naming a custom location through the `cli_path` option, written `ClaudeAgentOptions(cli_path="/path/to/claude")`.